**COQL needs a `where` clause (Small Business plugin)**

COQL queries, which skills run against Zoho CRM with `executeCOQLQuery`, always need a `where` clause, according to `crm-of-record.md` in Anthropic's Small Business plugin. This query has none:

```
select Deal_Name, Amount from Deals limit 12
```

It fails with `SYNTAX_ERROR: missing clause`. Rather than assume the query is malformed, the skill is told to add a permissive clause, such as `where Amount > 0` or `where Lead_Status != 'Not Qualified'`.